The admin portal of a civil engineering contractor is gaining a Claude tab with four actions: see everyone's cap and spending, open one cap's record, give a person a custom cap, and remove it. The company is on Claude Enterprise, and the developer needs a route for each action.

The Spend Limits API has eight endpoints across two resources, spend limits and spend limit increase requests. The four in the spend limits resource match the tab:

- `GET /v1/organizations/spend_limits/effective` reads each member's effective limit and period-to-date spend.
- `GET /v1/organizations/spend_limits/{spend_limit_id}` reads one configured limit.
- `POST /v1/organizations/spend_limits` sets a per-user override.
- `DELETE /v1/organizations/spend_limits/{spend_limit_id}` clears the override.

All four require an Enterprise Admin API key, with `read:spend_limits` for the `GET` calls and `write:spend_limits` for the others. Claude Console organizations cannot call them.